Not finding a Claude model among those supported on `bedrock-mantle` doesn't prove that Amazon Bedrock lacks it. The two endpoints, `bedrock-mantle` and `bedrock-runtime`, carry different sets of Claude models, so the next step is to look at the models on `bedrock-runtime`. Claude Mythos 5.2 and Claude Fable 5.2 are examples that only that second endpoint serves. For a model-by-model answer on which endpoint to call, AWS publishes a documentation page titled "Endpoint availability by models".